**Questions and answers: secrets and tokens in the Claude for Manufacturing custom-connector skill**

The custom-connector skill belongs to Anthropic's Claude for Manufacturing plugin and instructs Claude on building connectors to a plant's systems. These answers reflect the skill's own rules and reasoning.

*Can a connector use a password?*
No. The rule reads "Tokens and OAuth only. Never a password." A password has neither an expiry nor a scope, so it remains a standing secret. A token can be scoped, rotated and revoked without affecting anything else the account can do.

*Can the connector run on an employee's existing login?*
It should not. The skill requires a dedicated integration user. A personal login takes the connector down when its owner leaves or moves to another role, and revoking it would shut that person out of everything else they use it for.

*May someone paste a credential into the conversation, or have it read back to confirm it?*
Neither is allowed, and typing it is excluded too. Should someone paste one regardless, Claude is to tell them plainly that it should be rotated. Having gone unused does not restore a credential that has appeared in a chat transcript.

*Do tokens bring problems of their own?*
They expire. The skill groups connectors into numbered tiers, and its failure table lists token expiry as a way that tier 1, 2 and 3 connectors fail. Claude is expected to name the renewal path.

*What else breaks connectors in those tiers?*
Vendors change API versions without warning, and the surface has to be re-tested whenever that happens. Tier 3 connectors carry one further risk, rate limits, which are hit under real load rather than during testing.